After a reorganization, an airline's maintenance-manual search tool gets a fresh Azure subscription of its own. The tool calls Claude through Microsoft Foundry. Its developer knows that a sister team's subscription already has Anthropic's no-retention arrangement, as does the company's Claude Console organization, and expects the new subscription to inherit it.

Nothing is inherited. On Microsoft Foundry, legacy zero data retention (Legacy ZDR) is off unless Anthropic has enabled it for the specific Azure subscription. Zero data retention on another Azure subscription doesn't carry over, and neither does zero data retention on a Claude Console organization.

To have it on the new subscription, the developer requests Legacy ZDR through the Anthropic account team or the Microsoft seller. It is offered to eligible customers under both hosting options, subject to Anthropic's approval.